Preparing a seminar on AI in programming, a university lecturer wants a reading in which builders explain, in their own words, why software that works on its own differs from software that suggests the next line of code. Anthropic published a customer interview that fits: "Building an autonomous AI engineer: A Q&A with Cognition." Cognition is the company behind Devin, one of the first AI software engineers. The two speakers are Scott Wu, Cognition's CEO, and Walden Yan, its co-founder and CPO. The conversation covers three themes: what makes autonomous agents fundamentally different from code-completion tools, how Claude's capabilities have shaped Devin's evolution, and what is ahead for software engineering. The lecturer could assign one discussion group to each theme.